**`tool_use.name` over 200 characters before Claude Code v2.1.281**

Before v2.1.281, a `tool_use.name` (the name on a tool call) longer than 200 characters stayed in Claude Code's conversation history. The Claude API rejected every request that re-sent the conversation, `/compact` and `--resume` included, so the error repeated and the conversation was stuck. To recover, update and then resume the conversation:

```bash
claude update
```

The updated version repairs the overlong name as it loads the transcript.